**Can I get a reason along with the label? Using Claude to classify support tickets.**

Yes. Claude can give a short explanation of each classification, so a ticket labeled "Billing inquiries" can arrive with a brief account of why that category was chosen.

The explanation serves two purposes. It helps your support team trust the automation, because they can see the stated basis for a routing decision. It also helps them adjust the automation when needed, for instance after reading the explanations for tickets that went to the wrong place. Many traditional ML models provide little insight into their decision-making process, so needing explanations is one indicator for choosing an LLM such as Claude for ticket classification.